A personal benchmark, as taught in the Claude Academy course "AI Fluency for Scientists" (beta), is a small set of test tasks drawn from your own work. It gives you a repeatable way to measure whether AI is improving at the tasks you care about. When a new model comes out, running the benchmark tells you in minutes whether that model is better at those tasks. Claude Academy recommends building one because public benchmark scores say little about any one person's work.